**Q: Once my marketplace command passes its tests, I figure it meets plugin-dev's Marketplace Success bar and I can leave it alone. Correct?**

Not according to that guidance. Testing satisfies only part of the Marketplace Success list in `marketplace-considerations.md`, from the plugin-dev plugin's command-development skill (anthropics/claude-plugins-official). Reliable means the Claude Code slash command is thoroughly tested and handles edge cases. Two other principles continue after release. Maintainable means versioned, updated regularly and supported. User-focused means offering great UX (user experience) and being responsive to feedback. The reference's sample version strategy suggests patches as needed, minor releases monthly, and major releases annually or as needed.